Something drove up token consumption at a pharmacy-inventory app during the first week of September, and the on-call developer needs to know which day. The app's reorder assistant has its own workspace, the Claude Platform unit that separates one project's API usage from the rest, so the Usage and Cost Analytics API can break that week down by day. In the Python SDK, the call sits under `client.beta`:

```python
import anthropic

client = anthropic.Anthropic()

rows = client.beta.organization.analytics.usage.list(
    starting_at="2026-09-01T00:00:00Z",
    ending_at="2026-09-08T00:00:00Z",
    time_bucket_width="1d",
    workspace_ids=["wrkspc_01JwQvzr7rXLA5AGx3HKfFUJ"],
    group_by=["workspace_id"],
)

for row in rows:
    print(f"{row.starting_at} {row.group.workspace_id}: {row.usage.total_tokens}")
```

Setting `time_bucket_width="1d"` produces daily buckets, and `workspace_ids` narrows the query to the assistant's workspace. Each row exposes its start in `row.starting_at`, its workspace in `row.group.workspace_id` and its token count in `row.usage.total_tokens`, so the spike shows up as the largest printed number.